Security teams are the audience that Anthropic says it built its codebase vulnerability scanner for, and Anthropic states that it is also a user of the product. Available in public beta for Claude Enterprise, the scanner reports validated findings along with a recommended patch for each one. Its name is Claude Security.